Lucía runs a developer meetup and wants a short link on her last slide so attendees can install the `code-review` plugin for Claude Code in VS Code. The full link she drafted barely fits on one line.

She can shorten it. In the Claude Code VS Code extension's `install-plugin` URL, leaving out the `marketplace` parameter makes it default to `anthropics/claude-plugins-official`, which is Anthropic's official marketplace. Since `code-review` is listed there, this link is enough:

```text
vscode://anthropic.claude-code/install-plugin?plugin=code-review
```

The shortcut only suits plugins from that official marketplace. For a plugin listed anywhere else, Lucía would have to include `marketplace` with that marketplace's source: a GitHub `owner/repo`, an `https://` URL, or a git SSH address. The `plugin` parameter is required in every case.